**Cached token counts per prompt template: keep or purge?**

*Our billing service stores a token count for every template, all measured against Claude Haiku 4.5. We're switching to Claude Haiku 5.5 next sprint.*

Purge them and measure again. Identical text yields higher numbers on Claude Haiku 5.5, both in the `usage` fields of responses and in token counting results, so the stored values understate what you'll send. Run token counting on each template with the new model ID:

```json
"model": "claude-haiku-5-5"
```

After that, rebuild the cost estimates from two new inputs: the fresh counts and Claude Haiku 5.5's own prices. Those prices are higher for long prompts, so check any templates that grow large against long context pricing before you publish new figures.